A team that wants the first-party Claude API's data retention policy while working on AWS or Google Cloud gets it from two offerings where Anthropic is the data processor: Claude Platform on AWS, and Claude Models on Google Cloud (Anthropic managed). Zero data retention, meaning Legacy ZDR, can be requested for either one. These offerings differ from Amazon Bedrock and Claude Models on Google Cloud (Google managed), where the cloud provider processes the data and its own retention documentation applies.